# Questions and answers: getting started with Claude Tag and Claude Managed Agents

**How can a team begin building a human-agent team with Claude?**
Claude Academy's collection on human-agent teams, in which people and AI agents work together, lays out two routes. A team can use Claude Tag, or it can build a multiplayer agent of its own on Claude Managed Agents.

**Claude Tag is in our workspace, but nobody knows what to ask it. Where are examples?**
"Tasks to try with Claude Tag in your workspace" is a catalog made for that moment. It lists tasks worth handing to Claude Tag after it has joined a workspace. For each one, it gives the starting prompt and describes what comes back.

**What is Claude Managed Agents?**
It is a suite of APIs for building agents that are ready for production. Claude Academy introduces it in "What is Claude Managed Agents?".

**Who decides which tools a Managed Agents agent has?**
The developer does. In Claude Managed Agents, the person building the agent defines its tools, its environments and its success criteria.

**Is there a tutorial for a first agent, and who is it for?**
Yes. "Get started with Claude Managed Agents" is meant for developers. It shows how to create a first autonomous agent using the Claude API.

**Which resource fits which person?**
Someone looking for a prompt to try with Claude Tag should open the task catalog. A developer who wants to build an agent through the Claude API should open the Managed Agents getting-started guide.